Kwame notices that his "was my skill invoked" check passes in the report but doesn't move the score, and it carries the label `scored: false`. He wonders whether the grader file is broken.

Nothing is broken. In a two-arm run of `claude plugin eval` (Claude Code v2.1.269 or later), each case runs both with the plugin loaded (the with-arm) and without it (the without-arm), and `Δ` is the first score minus the second. A check like "the skill was invoked" can never pass without the plugin. Counting it would push the without-arm toward zero and inflate `Δ`.

To keep the arms comparable, Claude Code leaves such graders out of the score in both arms and reports them in the with-arm as pass/fail indicators only. The exclusion doesn't apply under `--ablation none`, to graders marked `arm: both`, or when it would cover all of a case's graders.